**Q: Somebody raised a spend cap on our Claude apps gateway and nobody on the team remembers doing it. How do I find out who?**

Read the mutation trail from the gateway's admin API:

```
GET /v1/organizations/spend_limits/audit
```

The response shows who changed which cap, with a snapshot of the state before and after each change. Events are ordered newest first, so a recent edit is near the top. Every mutation is attributed to either `admin-key:<id>` or `oidc:<sub>`, where `sub` is the stable user ID from your identity provider. A page holds 100 events by default; for older ones, pass the numeric `id` of the last event you received as `after_id`. The trail is retained for `admin.audit_retention_days`, which defaults to 365.